# Code review: a script that summarizes a new agent

This shell script uses `jq` to print details from `agent.json`, a saved response of the Create Agent endpoint (`POST /v1/agents`, Claude API Managed Agents beta). The request had sent `"model": {"id": "claude-opus-5-5", "effort": "high", "speed": "standard"}`, the object form of `model` that replaces a bare model string and sets effort and speed alongside the model, plus `"tools": [{"type": "agent_toolset_20260401"}]`.

```bash
jq -r '.model.effort' agent.json
jq '.skills[] | select(.version == 1)' agent.json
jq -r '.tools[].type' agent.json
```

**Line 1.** The author assumes the response mirrors the request. The example request gives `effort` as a string, but the sample response wraps it in an object with a `type` field, such as `{"type": "low"}`, inside a `model` object that also contains `id`, `inference_geo` and `speed`. Read `.model.effort.type`.

**Line 2.** Skill versions in the sample are strings, so a comparison with the number 1 does not match them. Each entry has `skill_id`, `type` and `version`: `{"skill_id": "xlsx", "type": "anthropic", "version": "1"}` for an Anthropic skill, and `{"skill_id": "skill_011CZkZFNu9hAbo3jZPRgTmx", "type": "custom", "version": "2"}` for a custom one.

**Line 3.** Printing the type only repeats what was sent, since the request's toolset entry had no field besides `type`. The response adds `configs`, the per-tool configurations, and a resolved `default_config`. The sample has an empty `configs` and `"default_config": {"enabled": true, "permission_policy": {"type": "always_ask"}}`.

Suggested version:

```bash
jq -r '.model.effort.type' agent.json
jq '.skills[] | select(.version == "1")' agent.json
jq '.tools[] | select(.type == "agent_toolset_20260401") | .default_config' agent.json
```